Kofi, a platform engineer, keeps his team's Claude plugins in a public repository on github.com and re-zips them by hand after every change. He wants pushes to flow out to colleagues instead. A GitHub-synced marketplace, available to Claude Team and Enterprise organizations with Cowork and Skills enabled, manages plugins as code: after changes are pushed, a sync updates the marketplace, triggered either manually or automatically. The repository can be hosted on github.com or on the organization's GitHub Enterprise host. Kofi's current setup has one blocker, though. On github.com the repository must be private or internal, because public repos aren't allowed for organization marketplaces. He needs the plugins in a private or internal repository before an Owner connects it.